**Q: We've run services on Google Cloud for years. If we build agents on Anthropic's SDK, how does telemetry reach our monitoring, and where can we enforce policy?**

Both points appear in the description of the Anthropic and Google Cloud webinar "Claude on Google Cloud: Monitoring and Securing Agents at Scale". On telemetry, it says Anthropic's Claude Agent SDK emits OpenTelemetry traces and audit events into Google Cloud Observability. On enforcement, it says the SDK's hooks and permission layers let developers enforce policy on every tool call.

The traces and audit events relate to the webinar's question of how to trace and audit what an agent actually did. The hooks and permission layers relate to its other question, how to enforce what an agent is allowed to do. The session lists how both work as something attendees will learn.